An engineer is investigating why one worker in a codebase sweep consumed so many tokens. He streams the Managed Agents (beta) session, collects the events that mark each finished model call, and finds that they add up to only a fraction of the run's usage.

Nothing is missing from the bill. The session-level event feed includes `span.model_request_end` events, which hold the per-request detail, only for the primary thread, meaning the orchestrator. Worker threads appear in that feed as delegation traffic such as `session.thread_created` and `agent.thread_message_received`, without their individual model requests.

To see request-by-request usage for a worker, he has to read that thread's own event feed. If totals per worker are enough, he can skip events: `client.beta.sessions.threads.list(session_id, betas=BETAS)` in the Python SDK returns each thread with its cumulative `usage`, including `usage.list_cost`.